**Decision guide: when /math-proof:solo stops instead of working**

The solo skill in Anthropic's math-proof plugin for Claude Code tells Claude to work unattended and never stop to ask questions, because no one is there to answer. The task is pure reasoning, with no web access, no code execution, and the shell limited to `mkdir`, `cp` and `cmp`. Before the mathematics begins, though, several checks can end the run with a short explanation. DIR below means the run directory.

**Does the argument open with a setting other than DIR=path?** A leading NAME=value token, where NAME is two or more capital letters and underscores and value is a whole number, is not supported. Claude is to say in one sentence that solo takes only DIR=path, that round and wave settings belong to /math-proof:siege, and that the problem can be given as a file path if the token is part of it, and then stop.

**Does it look like a path with no file behind it?** If no file exists and the text is a single line ending in .md, .txt or .tex, or one token containing "/" or "\", Claude reports the absolute path it checked and stops. An existing file is used as the problem file, and other text is the problem verbatim, including mathematics like "AB=AC".

**Does DIR/notes.md already exist?** Claude compares DIR/problem.md with the given problem, ignoring whitespace and line endings:
- Different problem: stop and point to `DIR=<another directory>`.
- Same problem, with the notes and proof.md recording the solution as complete: say where proof.md is, mention `DIR=<another directory>` for a fresh attempt, and stop.
- Same problem, unfinished: continue from the last recorded point.